**Resend, give up or move on after an uncredited retry**

Retry logic for fallback credit (beta) on the Claude API has to decide whether another attempt can still redeem a refusal's token. If the token couldn't be checked, an identical resend is the right step; the `reason` is `temporarily_unavailable`. If 5 minutes have passed since the refusal, or a single-use token can't be used, no attempt will redeem it; that is `expired`. If the request was served with no credit and nothing in it needs changing, the value is `reprice_unavailable` or `not_enabled`, both of which can occur in either redemption mode.